A freelance developer is writing validation for the browser actions in a library's book-renewal bot. When a request to look up an element by description comes in, she has to decide which fields to insist on and which to let go missing.

In the Claude API's beta browser toolset, that request is the `find` action, and its input, `BetaBrowserFindInput`, has two fields. The required one is `query`, a string holding the natural-language description of the element or elements to find. The optional one is `tab_id`, a string or null that names the tab to act on; when it is left out, the active tab is used.

```json
{
  "type": "tool_use",
  "id": "call_02",
  "input": { "query": "search bar" },
  "name": "find",
  "toolset_name": "browser"
}
```

Her validator should reject a `find` input with no `query` and accept one with no `tab_id`.